Asked to look up frost dates online, a garden center's planting-advice agent can't do it, and the developer starts hunting for a firewall rule that might be blocking the agent's server from the web. The deployment uses self-hosted Claude Managed Agents.

The place to look first is the configuration. The web search and web fetch tools are both off until you turn on the web tools in the server's settings. Opening the server's firewall to websites isn't part of the fix, because the server makes no connection of its own for these tools. They are run by the inference provider, the service that answers the server's model calls (the Claude API by default).

One condition applies: the provider runs these tools where it offers them, so the developer should confirm that the configured provider does.